A tool that must receive a place and may receive a temperature unit can be described to the Claude Messages API with two string properties. In Anthropic's beta example, `location` and `unit` each get a `type` and a `description` under `properties`, and only `location` is listed in `required`. This object schema is the tool's `input_schema`, which sits beside the tool's `name` in an entry of the request's `tools` array.

```json
"input_schema": {
  "type": "object",
  "properties": {
    "location": {"type": "string", "description": "The city and state, e.g. San Francisco, CA"},
    "unit": {"type": "string", "description": "Unit for the output - one of (celsius, fahrenheit)"}
  },
  "required": ["location"]
}
```